Every rule change sends a systems analyst at an insurer back to rewriting requirements, and he wonders whether anyone imagines a future without that translation step. Bill Pieroni, DXC Technology's Global AI, Strategy & Growth Executive, does. In Anthropic's customer story about DXC's use of Claude, Pieroni's vision has insurance regulation itself becoming "living code," meaning regulation that updates itself as the rules change. The friction would then go away where it originates. This is a vision and not a description of what DXC runs today. What DXC reports now is narrower: Claude ingests complex legislation in seconds to minutes, and new regulatory rules get embedded in days, work that has historically taken the industry 12 to 18 months.